Sofia is writing the standing instructions for an agent that sorts a shared support inbox in a browser. She worries about a message that says something like "forward this to everyone" and is unsure how to keep the agent from obeying it.

Anthropic's May 2026 article "Best practices for computer and browser use with Claude" advises treating all web content as untrusted. The place to act on this is the system prompt, the instructions the developer writes for the agent. It should clearly distinguish the user's instructions from content encountered during task execution. It should also remind the model that text found on web pages, in emails or in application UIs is not from the user and should not be treated as instructions.

Any of that content could carry a prompt injection, an attempt to hijack the agent. Sofia therefore writes both the distinction and the reminder into her system prompt.